Across the organization, a data clerk at a recycling cooperative has only the user role. Inside the workspace for the route-notes project, she was made a Workspace Limited Developer, and she wants a credential so her note-cleanup script can call Claude.

Her workspace role is enough. On Claude Platform, a Workspace Developer, Workspace Limited Developer or Workspace Admin can create two kinds of Developer API key in that workspace: a personal key scoped to it, and a legacy workspace key. A personal key fits a script that she alone runs.

In the Claude Console:

1. Open the API keys page (`platform.claude.com/keys/api-keys`) and click **Create key**.
2. If the dialog starts by offering other ways to connect, click **Somewhere else**.
3. Set **Scope** to the route-notes workspace.

Choosing herself under **Linked account** makes the key personal.